**The manual Docker Compose flow for MCP tunnels**

The manual flow, also labeled "Without programmatic access", is one of two Docker Compose install paths for MCP tunnels on Claude Platform, which are in research preview. It applies when **Set up programmatic access** was not turned on for the tunnel, and it also suits local development and testing. Its compose file has no `setup` service. You do that work by hand: fetch the tunnel token and domain from the Claude Console, generate a CA and server certificate with `openssl`, and register the CA in the Console.